**Where is that order?**

An office manager searches the shared inbox for tracking numbers whenever a colleague asks about a delivery. The developer helping her can start from the Package Tracker example for the TypeScript email agent demo in `anthropics/claude-agent-sdk-demos`. The example belongs to the UI State and Components Specification, which is a design spec and does not record shipped behavior.

Parcels live in persistent UI state with the ID `package_tracker`. Two listeners, scripts that update state from emails, split the work: `shipping-notification-listener.ts` detects shipping emails and adds them to the tracker, and `delivery-update-listener.ts` updates status from carrier emails.

The chat can show a journey timeline (`package-timeline.tsx`), a map of package locations (`delivery-map.tsx`) or a filterable list (`package-list.tsx`). For manual steps, `mark-delivered.ts` marks a package delivered, `report-package-issue.ts` reports one missing or damaged, and `track-package.ts` adds a tracking number by hand.